**Q: "Connector sprawl" at HubSpot: what was it, and how did Claude Cowork figure in?**

It was the pain point named by Kathie Lui, Product Manager for Central AI at HubSpot. As Claude Cowork rolled out across the company, she managed requests to add new tool integrations through ServiceNow requests and Asana tickets. At the same time she fielded questions in Slack, tracked approvals in Google Sheets, and coordinated with HubSpot's security review team. She described it as the same kind of work happening in four different places. Cowork helped with more than one workflow, she said: "It was the first tool that could sit on top of all the others." For someone working across many teams and platforms, she called that continuity a big shift.